A game developer had chosen Opus 5.5 in Claude Code, raised how hard it worked, and tuned when long conversations got compacted. After an update he found a different model running and his tuning gone.

Claude Code 2.1.354 (December 21, 2026) caused both. It moved Opus 5.5 and Sonnet 5.5 picks saved to an account over to the 5.6 models; on Enterprise, that happened once an admin allowed it. Model IDs written in settings stayed as they were. Effort started at medium on Opus 5.6 and Sonnet 5.6, and an effort level or auto-compact window saved for Opus 5.5 or Sonnet 5.5 did not carry over.

He has two routes. To keep Opus 5.6, he sets his values again with `/effort` and `/autocompact`. To return to the earlier model, he runs:

```
/model claude-opus-5-5
```